Most jobs at a wedding-stationery shop's ordering app follow one house checklist for proof sheets, but custom orders come with criteria assembled at checkout. The developer wants to know whether both kinds can feed an agent that revises until the proof passes.

They can. In Claude Managed Agents (beta), the `user.define_outcome` event takes its rubric, the markdown criteria used for grading, in either of two forms. In these Python fragments, `RUBRIC` is a markdown string and `rubric` is the object returned by a Files API upload:

```python
# inline text
"rubric": {"type": "text", "content": RUBRIC},

# uploaded file
"rubric": {"type": "file", "file_id": rubric.id},
```

Inline text suits the custom orders, whose criteria are used once. The house checklist fits the file form, since a rubric uploaded through the Files API can be reused across sessions.